On many Claude models, reasoning from every previous turn of a conversation stays in the context when the thinking blocks are returned, unless the developer changes that default. The group includes one Haiku model, Claude Haiku 5.5, and four Sonnet models: Claude Sonnet 4.6, 5, 5.5 and 5.6. Among Opus models it covers Claude Opus 4.5, 4.6, 4.7, 4.8, 5, 5.5 and 5.6. Claude Mythos Preview, Claude Mythos 5, 5.1 and 5.2, and Claude Fable 5, 5.1 and 5.2 complete the list.